A developer building a desktop writing assistant connects it to a notes server and a file-storage server. His code requests credentials without saying which server each is for, and he worries that one meant for notes could be replayed against storage.

His assistant is an MCP client, and the Model Context Protocol (MCP) authorization specification (2026-07-28) says MCP clients MUST implement and use the `resource` parameter defined in RFC 8707, Resource Indicators for OAuth 2.0. The parameter explicitly specifies the target resource for which a token is requested, and clients MUST include it in both authorization and token requests. The requirement aligns with the recommendation in RFC 9728 Section 7.4. It binds access tokens to their intended resources so they cannot be misused across different services; this audience binding applies when the authorization server supports the capability.